**Explaining a refusal or stopping Claude from a permission hook**

When a Claude Code hook refuses a tool permission request, it may want to give Claude the reason or halt Claude entirely. Each goal has its own field in the `decision` object of a `PermissionRequest` hook, and neither field applies to an `"allow"` answer. They go only with `behavior: "deny"`. The explanation for Claude is written in `message`. Stopping Claude takes the value `true` in `interrupt`.